Getting a first bank connected to Claude starts in the side menu, or under More, where US users on Pro, Max, or Ultra plans open the Personal Finance beta. After "Get started," an optional goals step ends with "Continue." Next comes "Link accounts with Plaid," then a "Connect Plaid to Claude" screen that shows what Claude will be able to access, confirmed with another "Continue." Inside Plaid, the bank-connection network, the user picks a bank, signs in, and selects accounts to share. Once those accounts appear in Claude, "Done" finishes and "Link another account" adds more.